**Worked example: preparing for a client meeting with the Conquest MCP Server**

Suppose an advisor has a client meeting coming up and has connected Conquest to Claude through the Conquest MCP Server. The preparation can be split into the three tasks that the server supports without context switching, and tool names can be matched to each.

1. **Pull up the client's plan.** The advisor starts with the plan itself. Among the server's retrieval tools, `get_plan_data` and `get_plan_portfolios` are the names that match this step.
2. **Check progress toward the client's goals.** The relevant names here are `get_plan_goals`, `get_plan_kpis`, `get_plan_projected_values` and `get_plan_insights`, all of which retrieve plan information.
3. **Explore strategies.** Strategies come from Strategic Advice Manager® (SAM), Conquest's AI expert system. The retrieval tool `get_plan_strategies` covers a plan's strategies, and the strategy tools include `get_strategy_suggestions` and `get_strategy_annotations`.

An advisor who wants to go beyond looking at strategies has three more strategy tools available: `apply_strategy`, `set_strategy_enabled` and `update_strategy_settings`.

Meeting preparation of this kind is one of the areas where the server's Claude marketplace listing promises a gain. It claims that working with Conquest in Claude makes meeting prep faster, and it adds two further claimed results, namely more robust plans and deeper client conversations.